The reference file `learning-commons-kg.md`, part of the `k12-lesson-plan-creation` skill in Anthropic's k12-teacher-skills repository, sets rules for using the Learning Commons Knowledge Graph (KG). For English Language Arts (ELA) and Science lessons, it tells Claude to make all the KG calls in sequence before drafting and to extract only what is specified. Skipping the calls while the KG is connected is classed as a critical failure. Findings may surface in chat only through the draft's one-line standard read-back, never as a results summary.